**Our chatbot runs on Claude Haiku 4.5 with thinking on. Why do we lose cached messages whenever the customer types a new question?**

By default, Claude Haiku 4.5 keeps thinking blocks (the model's reasoning) only for the turn in progress. The customer's new question is a user message that isn't a tool result, and a message of that kind removes all the earlier thinking blocks. The prompt cache then misses from the first removed block onward. Cached tools and the system prompt are kept; the miss falls on the messages.

Claude Sonnet 4.5, Claude Opus 4.1, Claude Opus 4, and Claude Sonnet 4 do the same on platforms that still serve them. Thinking block clearing can change this default, and models such as Claude Haiku 5.5 keep thinking from all earlier turns.